Client control is one of the security points in SEP-1034, the Model Context Protocol (MCP) proposal created 2025-07-22 that extended default values to all primitive types in elicitation schemas. In elicitation, a server requests information from a user on demand, and it may suggest values through the optional `default` field. Supplying such a value does not shift authority to the server: the client retains full control over what data is sent to servers. SEP-1034 has Final status and is preserved as a historical record, so implementers should rely on the current MCP specification for authoritative requirements.